An HR director is introducing a powerful new AI tool to forty people, and the stream of updates and questions already feels like too much for everyone to follow. Betty Woods, Scaled Success Lead for Global Programs at Miro, told Anthropic that her number one piece of advice for teams adopting Claude Cowork is to nominate a few champions within the team to lead the charge. She gave these champions three jobs. They stay on top of updates, they filter down what the team actually needs to know, and they act as "a first line of defense for questions." Woods said that having such dedicated people makes adopting a powerful new tool feel a lot less overwhelming. At Miro, Claude Cowork spread on the strength of what its champions are building with it.